**Q: I usually just skim the summary line of a failed CI job. I assume that's enough for the On-Call Kit's test-failure triage too?**

The example says it is not enough. The fourth check in `test-failures.md`, the worked-example triage reference in Anthropic's On-Call Kit, is titled "Read one failure honestly". It calls for pulling the full log of one representative failure from the log store, not just the summary line. The stated reason is that infrastructure failures "masquerade as test failures constantly", and the file names three kinds: OOM (out of memory), timeouts and image pulls. The check asks for a single representative failure, not every failing job. The file's content is labeled fictional and is meant to be replaced by each team.